**Checking an answer against the passage it came from in Word**

A reader who asks "What assumptions drive the revenue forecast in section 3?" usually wants to see the text behind the reply. Citations that jump straight to the referenced section on click make that check quick. They are part of how Claude for Word, the Claude add-in for Microsoft Word on Pro, Max, Team, and Enterprise plans, responds when asked about particular clauses, sections, or defined terms in the document at hand.